`claims.sub`, `claims.email`, `audience` and `condition` are four scoping controls in an Anthropic federation rule for Google Cloud, used in Workload Identity Federation (WIF) for the Claude API, and their roles do not overlap. The first fixes the Google service account's stable numeric ID. The second fixes its readable address. `audience` causes the rule to reject identity tokens issued for other consumers. A `condition`, on Google Kubernetes Engine (GKE) and for tokens requested with `format=full`, confines the rule to the nodes of one project.